Paxton Legal Research is a listing from Paxton in the Claude marketplace. It offers a connector for researching U.S. law from inside Claude, and its tagline reads "Research U.S. law in Claude—with citations you can open and verify." Paxton describes the aim as turning a legal research question into authorities that the user can inspect, so that a researcher can open a cited authority and check it directly.